A board-game companion app settles rules disputes in two modes: casual play and tournaments, where tangled card interactions deserve more careful rulings. It runs on Claude Opus 5.6, and its developer wants a dial for how hard the model reasons in each mode.

That dial is `output_config.effort` in the Claude API's Messages request. On Claude Opus 5.6, Claude Sonnet 5.6 and Claude Opus 5.5, thinking is always on, and both a thinking budget and `{"type": "disabled"}` return a 400, so effort is how depth gets controlled. The default on these models is `medium`, whereas Claude Opus 5 defaults to `high`.

Casual mode can leave effort unset. Tournament mode has to ask for more explicitly:

```json
{
  "model": "claude-opus-5-6",
  "max_tokens": 16000,
  "output_config": {"effort": "high"},
  "messages": [{"role": "user", "content": "Which of these two effects resolves first?"}]
}
```